# Decision guide: which control field answers an approval question?

Remote session transcripts from the Compliance API (`GET /v1/compliance/apps/sessions/remote/{claude_remote_session_id}/messages`) record approvals in content blocks with `type: "control"`. These cover permission requests for tool calls, their answers, and requests about tool calls on the user's own computer.

**To learn what the tool received or returned,** look elsewhere. A control block carries identifiers and decisions, never the tool's input or output.

**To learn who answered a permission request,** read `decided_by` on the block whose `subtype` is `permission_response`. `service` means Anthropic decided, `none` means nobody answered, and null means it is not known. `user` means the answer came from the session owner's signed-in Claude app, and it is not evidence that a person was present.

**To learn how far an allow extends,** read `scope` on the same block. It covers only this call for `once`, later calls of the tool in this session for `session`, later calls for one website for `site`, and the user's other sessions too for `always`. `other` means more than this call, in some different way. The field is null on a deny and when not known.

**To learn how a request to the user's computer was allowed,** read `approval_basis` on the block whose `subtype` is `remote_tool_call`:

- `attested`: the server matched the call to an approval from the user's Claude app.
- `carried`: the request went out as allowed on another basis, which leaves open whether a person approved the call.
- `ask`: the request was not sent as allowed. Requests to decline a call, or to say what became of one, fall here.
- null: the server sent the request as the session wrote it, in which case `decision` and `caller_permission_mode` are null as well.